An app that streams Claude's output may show a user the start of an answer and then learn that the response was cut off over a possible policy violation. The cause is a set of safety classifiers that examine each response as it is being streamed and are able to stop it. Claude Platform calls this outcome a streaming refusal. Code that reads the stream has two jobs when one occurs: recognize that the stream finished as a refusal, and throw away whatever text had arrived.